**Several of us create and remove Skills, some in the Claude Console, some from the CLI, some with scripts. Is there one place that tracks all that?**

Yes, provided your organization's Compliance API is turned on. Its Activity Feed records when Agent Skills and Skill versions are created and when they are deleted, covering changes made from the Claude Console, from a CLI sign-in, or with a Developer API key.

Timing matters. Nothing is recorded for operations that happen while the Compliance API is off, and those missed operations can't be recovered afterward. Set it up first, then start depending on the feed as your audit trail. On Claude Platform on AWS and Claude Models on Google Cloud (Anthropic managed), you audit Skills API requests with the cloud provider's logs.